The built-in hillclimb adapter, which converts an eval run directory into report state, loads `traces/<id>.json` directly as a `Turn[]` list. Tool activity appears as separate list items: a call is a `{role: "tool_call", name, content}` entry, and its result is a `{role: "tool_result", content}` entry.

```json
[
  { "role": "user", "content": "What is 5 + 7?" },
  { "role": "tool_call", "name": "add", "content": "{ \"a\": 5, \"b\": 7 }" },
  { "role": "tool_result", "content": "12" },
  { "role": "assistant", "content": "12" }
]
```

The file therefore uses the same shape as a transcript in state schema v2.